**Q: In skill-creator, each new iteration is always compared against the previous iteration as its baseline, isn't it?**

Not always. In Anthropic's skill-creator skill, from the claude-plugins-official repository, the baseline (the runs a revised skill is compared against) depends on what you are doing.

If you are creating a new skill, the baseline is always `without_skill`, meaning no skill at all, and it stays the same across iterations.

If you are improving an existing skill, the skill tells Claude to use its judgment about what makes sense: either the original version you came in with or the previous iteration. In both situations, baseline runs are included each time the test cases are rerun.